**Q: Managed Agents: archive or delete?**

Archive, in almost every case where a run has simply ended. For Claude Managed Agents resources such as sessions, environments, and agents, archiving marks the resource finished, shuts down any live container, and takes it out of your workspace quota count. The record, configuration, and event history stay retrievable by ID.

Deleting is a different operation for a different goal: removing the record entirely. Most Claude Managed Agents resources expose a separate `delete` endpoint for that. "Most" is not "all", so don't assume every resource type has one. Reach for `delete` only when you want the record itself gone, and treat archive as the normal last step of a run.